`cache_control` placement is the second thing to fix when optimizing Claude API prompt caching. The marker sets a breakpoint, but three architectural decisions matter more and come first. The system prompt stays frozen. Tools and model do not change mid-conversation. Fork operations, which are side calls such as summarization, compaction or sub-agents, reuse the parent's exact prefix. Because the cache is a prefix match, a change early in the prompt invalidates everything after it, wherever the markers sit.